To bring a model's estimate of its own working time closer to the actual time, Anthropic supplies the model with information about its writing speed. That information takes the form of a short note, which the API inserts into the system prompt. The models that receive it are Claude Opus 5.6 and Claude Sonnet 5.6, and Anthropic's changelog entry of December 21, 2026, presents the note as the way their time estimates were improved.